A freelance developer is choosing tools for a client project and wants to see exactly what she gets before adding anything to Claude. The Descope plugin's marketplace listing answers this under "What's included," where it names six skills. Two handle migration: `auth0-to-descope` and `azure-ad-b2c-to-descope`. One, `descope-auth`, integrates Descope authentication into an application. `auth-review` runs a static security review of authentication and authorization. `descope-byos-builder` builds React custom screens on top of a Descope flow, and `descope-fga-schema` writes or edits FGA authorization schemas. Her client needs a new login and a check of the existing access rules, so `descope-auth` and `auth-review` are the two skills she expects to use first.